**Rollout checklist: Claude Science compute for a lab team**

Use this list when preparing machines to run Claude Science code, especially on Team and Enterprise plans.

**Supported machines.** As a personal computer, a Mac, Linux computer or Windows PC qualifies. As a server, lab machine or cluster, the machine must be a Linux machine, an Apple silicon Mac, or a Windows PC with WSL (Windows Subsystem for Linux).

**Minimum Claude desktop app versions**

| Need | Version |
| - | - |
| Running code on an Intel Mac | 19.9903 |
| Running code on a Windows on Arm PC | 19.17116 |
| **Run directly on this Mac** (Apple silicon) | 19.9903, or 19.28495 on Team and Enterprise |
| **Disk size** choice on Windows | 19.39161 |
| Chat offer to run code directly on a Mac that can't run the virtual machine | 19.39161 |

**Owner tasks on Team and Enterprise**
- Allow **Run directly on this Mac**, which runs code in a sandbox with weaker file protection than the default virtual machine. Members turn it on in a chat that uses their Mac by selecting **Compute**, then the Mac. It covers all their Claude Science chats on that Mac.
- Add the Modal plugin from the Claude Directory (claude.ai/directory/modal) first, if members need cloud GPUs. Usage is billed to the Modal workspace.

**Warnings to pass on**
- The Windows virtual machine's disk can be set as high as 100 GB in the **Compute** settings, and it can't be shrunk afterward.
- Apple silicon Macs that can't run the virtual machine, such as those on macOS 13, show no **Run directly on this Mac** switch. Anyone who accepts the chat's offer to run code directly undoes it by turning off **Let Claude Science run code on this computer**. If code fails to run on macOS 13, updating to macOS 14 or later allows the virtual machine.